**Q: Our Anthropic organization has several workspaces. Do I have to download the whole key list and filter it myself to see the keys for just one?**

No, the API can do that filtering for you. The Claude API's List API Keys endpoint (`GET /v1/organizations/api_keys`, beta organization reference) has an optional `workspace_id` query parameter, a string that narrows the listed keys by Workspace ID.

```bash
curl "https://api.anthropic.com/v1/organizations/api_keys?workspace_id=wrkspc_01AbCdEfGhJkLmNpQrStUvWx" \
    -H 'anthropic-version: 2026-10-21' \
    -H "Authorization: Bearer $ANTHROPIC_API_KEY"
```

Replace the sample ID with your own workspace's ID. The filtered results are still paginated, with 20 keys per page by default, so check `has_more` before assuming you have every key for that workspace.